Developers who want an agent on Claude Sonnet 4.6 to remember things between conversations, while keeping full control of the implementation, get that control from a client-side design. In this design, what Claude learns is written to files, and those files live under a directory named `/memories`. The feature that works this way is Claude's memory tool, whose tool type is `memory_20250818`.